Tool identity across servers is one of the discussion topics on the current agenda of the Model Context Protocol (MCP) Security Interest Group, the community group that vets and routes MCP-specific security topics. The topic carries the status "Open", and the group has not assigned a champion to it.